Tom runs a furniture workshop in Leeds and dislikes long reports with American-style dates and strings of decimals. He wants something short that reads the way he writes.

The formatting rules for the business-pulse skill in Anthropic's Small Business plugin cover these details. Percentages take one decimal for trends, as in "▲ 8.3%", and are integers elsewhere. Dates in prose are human-readable and follow the owner's country convention: "14 Apr" for most countries and "Apr 14" for the US. Metadata uses ISO dates instead, such as "2026-04-14". Tom's report would therefore put the day before the month in its sentences.

Length has a rule as well. A Business Pulse report should aim for one page, with two pages as the maximum, and if a section balloons, the instruction is to tighten the prose.